The refusal check is the entry point to fallback credit recovery (Claude API beta, `fallback-credit-2026-07-01`), the retries on another model that follow a refused request. Anything other than a refusal is kept as is. Anthropic's Python example sends to `claude-opus-5-5`, retries a refusal on `claude-opus-4-8`, and prints `response.model` to show which model gave the final response. Here `send` is the example's request helper:

```python
response = send("claude-opus-5-5", messages)
details = response.stop_details
if details and details.type == "refusal":
    token = details.fallback_credit_token
```